**Lab notebook: a front-end generator running on Claude Opus 4.8 and Claude Sonnet 5**

*Monday.* The tool sends interface requests to either Claude Opus 4.8 or Claude Sonnet 5. My first test prompt was this:

```text
Create an analytics dashboard
```

Anthropic uses that exact line as its less effective example. The more effective version states the ambition, so I replaced mine with it:

```text
Create an analytics dashboard. Include as many relevant features and interactions as possible. Go beyond the basics to create a fully-featured implementation.
```

That change rests on a general principle that names no model, so it applies to current Claude models, including both of mine.

*Tuesday.* I compared the two model guides. "Prompting Claude Opus 4.8" covers response length, effort and thinking-depth calibration, tool use triggering, literal instruction following, subagent control, and design and frontend defaults. "Prompting Claude Sonnet 5" has the same list without subagent control, and it presents the topics as differences from Claude Sonnet 4.6. Design and frontend defaults is the shared topic closest to this project.

*Wednesday.* A colleague offered thinking-related prompt tweaks from other projects. I sorted them by the model whose guide lists the topic:

| Topic | Model |
| --- | --- |
| Passing thinking blocks back unchanged | Claude Fable 5.1, Claude Mythos 5.1 |
| Reducing thinking | Claude Sonnet 5.6 |
| Running without up-front thinking | Claude Sonnet 5.5 |
| Prompts written for thinking disabled | Claude Opus 5.5 |
| Effort and thinking-depth calibration | Claude Sonnet 5, Claude Opus 4.8 |

Only the last row names my models. A technique that names a model was measured on that model, so I will run any of the other four against my own evaluations before adopting it here.